# Worked Example: Testing AI on Last Quarter's Program Data

Claude Academy's Claude 101 course follows Rio, program director at Valley Veterans Services, as he checks whether AI can take over the data cleaning and formula work in his quarterly analysis of program attendance and employment outcomes.

**The test case.** Rio chooses last quarter because he holds two things for it: the raw, messy data from before he started, and the results he reached without AI. Both are necessary, since only known answers let him judge whether the AI arrives at the right ones.

**The habit.** After every response, Rio compares the output with what he knows to be true and writes down possible gaps. Some gaps close when he describes the task more fully, and that added information then belongs in his future prompts. Others turn out to be real limits in the AI's capability.

**First attempt.** He shares the data and asks the AI to analyze participation across the three months and graph how attendance correlates with employment success. The AI correctly identifies the correlation between attendance and job placement, but it overlooks a critical insight about the combined housing assistance and job placement program.

**Refinement.** Rio asks for another try with special attention to program type, and the AI catches its mistake. His note for later quarters says to request analysis by program type explicitly.

**A harder question.** Next he asks, "Can you also look at this based on when participants enrolled?" This is cohort analysis, grouping participants by enrollment time. Rio learns that the AI needs enrollment dates in the data for it; lacking them, it tries to infer the dates, which he does not want. He marks those results for cross-referencing later.